About a week of work became a day and a half when Claude was used on a market dataset analysis for research on Sudan. The analysis also yielded a processing script that is now in production, where repeated runs will build a larger understanding of market disruption and shifts in what was called one of the most vulnerable places in the world. These results were reported by Prosper Global through its AI Solutions and Delivery Manager, Nayid Orozco.